The owner of a wine-pairing app handed over $150 for speed experiments on its Claude API calls, and the developer reads that as permission to test options that make every pairing more expensive. It is not. A budget for measuring pays for the tests; a cost limit per task caps what each task may cost. A measured latency search needs the second because its plan puts paid levers (speed changes that cost more) on the table.

Unless the owner names a limit or says speed at any price, paid levers are priced and described, marked "not tried: above your cost limit", and not measured. The exception is a pairing of changes that could stay within the limit. A larger model or higher effort level also counts as paid, but it gets a quick first pass, because its cost per task is known only after running.